# Four mistaken assumptions about Bundle errors

Each belief below leads to a wrong fix when changing a Bundle through the Claude Tag API, a beta that only Claude Enterprise organizations can use. A Bundle collects plugins, credentials, domain entries, repositories and instructions.

**"`plugin_not_available` means my upload failed."** If this `400` arrives right after the upload, wait until the plugin's content scan finishes and try again. More generally, the code says that an added ID matches no plugin your organization can add. Compare each ID in `error.details.plugin_ids` with the conditions for adding plugins.

**"The secret is already stored, so an update can skip it."** That fails for an update that widens the set of requests the credential matches, and for one that changes another field of `auth`. Both return `400` with `credential_auth_required` until the secret is supplied in `auth` (`Auth` in C# and Go).

**"Only my own Bundle's domain entries affect my credential."** A domain entry anywhere in the organization can cause `credential_host_restricted` (`400`), even from a Bundle attached somewhere unrelated. An entry limited to certain methods or paths still counts, as does one that holds requests for approval. It may match a credential host or the token endpoint. The message text calls the entry a "network rule".

**"Deleting the duplicate guarantees that my credential gets in."** After `credential_already_exists` (`409`), replacing a credential whose type differs from yours does take a delete followed by a resend. The delete can't be reversed, however, and the resent request can still hit a different error.